**Our app has a "creativity" slider wired to `temperature`. Which field should it drive now?**

*I heard the Claude API dropped `temperature`, and I can't find what to connect the slider to. Sorry if this is obvious!*

Anthropic's recommended replacement isn't a field. For `temperature`, `top_p` and `top_k`, the advice is to leave them out of the request and shape Claude's behavior through prompting.

For your slider, that could mean mapping each position to different prompt wording, such as "Give a conventional, concise answer" at one end and "Offer unexpected ideas" at the other.

Don't rewire it to `top_p` or `top_k`. All three were removed in API version `2026-10-21` and return a 400 error there. Earlier versions return that error for non-default values on Claude 4.7 and later models and Claude Mythos Preview.